**Q: Besides batch, I track donor, technology and mitochondrial percentage for each cell. Is there a way to give those to scVI as well?**

There is: `scvi.model.SCVI.setup_anndata` in scvi-tools accepts such extra variables as covariates, through two arguments. Continuous values go in `continuous_covariate_keys`, and categories go in `categorical_covariate_keys`. The data preparation reference in the scvi-tools skill of Anthropic's Bio-Research plugin shows one example of each:

```python
scvi.model.SCVI.setup_anndata(
    adata,
    layer="counts",
    batch_key="batch",
    continuous_covariate_keys=["percent_mito", "n_genes"]
)

scvi.model.SCVI.setup_anndata(
    adata,
    layer="counts",
    batch_key="batch",
    categorical_covariate_keys=["donor", "technology"]
)
```

Following those examples, your donor and technology fields are categorical covariates, while mitochondrial percentage (`percent_mito`) is continuous, like `n_genes`. Each argument takes a list of names.